**A Ruby listing tagger that no longer gets its JSON**

A property website uses the Ruby SDK and Claude Sonnet 4.5 to turn agents' free-text listings into JSON with bedrooms, rent and amenities. The schema travels in the `output_format` parameter. Pointed at `claude-sonnet-5-6`, the request comes back with a 400 error.

The feature in use is structured outputs, and `output_format` is its deprecated parameter. On Claude Sonnet 5.6 it returns a 400 error when the `structured-outputs-2025-11-13` beta header is missing. Code coming from Claude Sonnet 4.5 or Claude Haiku 4.5 should move the parameter's value to `output_config.format`.

The spelling depends on the SDK language:

| Language | Field |
|---|---|
| Ruby | `output_config.format_` |
| Java, PHP | `outputConfig.format` |
| C#, Go | `OutputConfig.Format` |

For this Ruby app, the field name ends in an underscore: `output_config.format_`.